# Review of a rollout plan for EFS customer-owned storage

An engineer drafted a plan for Enterprise Frontier Safeguards (EFS, in beta) on Claude Platform. The draft covers customer-owned storage, which keeps workspace data in a bucket in the company's cloud account in place of Anthropic-managed storage. The reviewer left four comments.

**Draft:** "The whole setup runs through the Admin API, so nobody opens the Claude Console."
**Comment:** One Console step remains. The Admin API handles registering, activating, and attaching the bucket, but the setup file is obtained from the Claude Console. The alternative is to create the bucket, its key, and its roles and then connect them in the Console.

**Draft:** "Transcripts and Safety Cases must go to our bucket."
**Comment:** On Claude Platform that is our decision. The requirement covers Sealed Safety Data, meaning prompts, responses, and model reasoning encrypted in Anthropic's format. The stricter rule, where Transcripts and Safety Cases also need the customer's bucket, applies on Claude Models on Google Cloud (Anthropic managed).

**Draft:** "We will review past prompts by opening Safety Correspondence."
**Comment:** That won't work, since Safety Correspondence never has prompts or responses in it. It holds Safety Cases, Safety Notices, and our Safety Case Responses. For a readable prompt and response, the category to use is the Transcript.

**Draft:** "Storage is free."
**Comment:** It is free only on Anthropic's side. Our cloud provider will still bill storage, reads, writes, key operations, and any applicable network transfer.